**Q: How much did a seat at Code with Claude: Extended in Tokyo cost, and could anyone get one?**

There was no charge: in-person attendance at Code with Claude: Extended Tokyo, scheduled for 11 June 2026, was free. Getting in was restricted, though. Anthropic said that space was limited and that, given the demand for in-person attendance at Code with Claude, invites to Extended were made to existing applicants. The Extended day itself was a second event that Anthropic added just for independent developers and early-stage founders, after in-person demand for Code with Claude far exceeded the company's expectations.